A student robotics team wants a chat window where members discuss their Python scripts with Claude across several turns, and where the mentor can add a rule later. The teammate writing it in C# is unsure how to structure the history.

With the Anthropic C# SDK, the history is one `List<MessageParam>` that grows and is passed as `Messages` on each Claude API call. It opens with a user message. After the first `client.Messages.Create`, three entries are appended in order: the assistant's reply, the next user message, and a `SystemMessageParam` (a mid-conversation system instruction, which goes right after a user message).

```csharp
List<MessageParam> messages = [new UserMessageParam { Content = "Review process() in utils.py." }];
var first = await client.Messages.Create(new MessageCreateParams
{
    Model = "claude-opus-5-6", MaxTokens = 1024, System = "You are a code reviewer.", Messages = messages,
});

messages.Add(new AssistantMessageParam { Content = first.Content.Select(b => new ContentBlockParam(b.Json)).ToList() });
messages.Add(new UserMessageParam { Content = "Now review the calling code." });
messages.Add(new SystemMessageParam { Content = "From now on, include type annotations." });

var second = await client.Messages.Create(new MessageCreateParams
{
    Model = "claude-opus-5-6", MaxTokens = 1024, System = "You are a code reviewer.", Messages = messages,
});
```